`extra.sendNotification` is the call an MCP tool handler uses to report progress, as shown in the `build-mcp-app` skill of Anthropic's `mcp-server-dev` plugin. The handler reads the client's token from `extra._meta?.progressToken` and sends a `notifications/progress` message only when that token is not `undefined`. Each message carries the token, the current step index, the total number of steps and the step's name.

```typescript
async ({ query }, extra) => {
  const token = extra._meta?.progressToken;
  for (let i = 0; i < steps.length; i++) {
    if (token !== undefined) {
      await extra.sendNotification({
        method: "notifications/progress",
        params: { progressToken: token, progress: i, total: steps.length, message: steps[i].name },
      });
    }
    await steps[i].run();
  }
  return { content: [{ type: "text", text: "Complete" }] };
}
```